**`Ctrl+W` in the Claude Code prompt**

`Ctrl+W` deletes from the cursor back to the previous whitespace in the Claude Code prompt. It ignores punctuation, so one press removes a whole path such as `src/utils/foo.ts` or an entire `--flag=value`. The deleted text is stored for pasting. When only the previous word should go, `Ctrl+W` removes too much: press `Option+Delete` on macOS or `Ctrl+Backspace` on Windows instead. This readline convention applies in Claude Code v2.1.261 and later.